Tomás is writing a provisioning script, and he has planned two steps around each user profile: one that creates its Google encryption and bucket settings, and a cleanup step that deletes them afterwards. He has not yet found a call for either step.

Neither operation exists. In the Claude API's beta, these settings live in a `BetaGoogleManagedDataControls` object, which stores a user profile's encryption key and storage bucket settings for Claude on Google Cloud's Agent Platform. Each user profile already has one. Reading and updating the object are allowed, while creating or deleting it is not.

Tomás can rewrite the create step as a POST to `/v1/user_profiles/{user_profile_id}/providers/google/data_controls`, the Update Google-Managed Data Controls endpoint. For cleanup, he can use the same endpoint to send `"type": "disabled"` for `cmek` or `storage`, which turns that control off and leaves the object in place.